Before planning on new-messages-only requests to the Claude Messages API, confirm that your model is one of the supported ones. Opus users qualify with `claude-opus-4-5-20251101`, `claude-opus-4-6`, `claude-opus-4-7`, `claude-opus-4-8`, `claude-opus-5`, `claude-opus-5-5` or `claude-opus-5-6`. For Mythos, the IDs are `claude-mythos-preview`, `claude-mythos-5`, `claude-mythos-5-1` and `claude-mythos-5-2`, and for Fable they are `claude-fable-5`, `claude-fable-5-1` and `claude-fable-5-2`. Also included are `claude-sonnet-4-6`, `claude-sonnet-5`, `claude-sonnet-5-5`, `claude-sonnet-5-6`, `claude-haiku-4-5-20251001` and `claude-haiku-5-5`. All of them work with message threads, which is a beta feature.